**Q: Incidents, human oversight, audits: what does vendor-ai-review look for?**

These are three of the core terms in the vendor-ai-review skill, from the ai-governance-legal plugin of Anthropic's claude-for-legal repository.

Incident notification concerns how and when the customer is told if the AI system fails, is compromised, or produces systematic errors that affect the customer.

Human review rights involve two questions: whether the customer can require human review of outputs in specific cases, and whether it can appeal or dispute an AI decision.

Audit / auditability asks whether the contract grants any audit rights. The skill names SOC 2, third-party audits and bias testing results as the things to look for.